**Q: We use forced `tool_choice` in three places for three purposes, and our new Claude model rejects it. Is there one drop-in replacement?**

There isn't a single one. On a model that doesn't support forced tool use, set `tool_choice` to `auto` (the default) and match the technique to what each forced call was doing:

- **Getting a particular tool called:** ask for that tool in a `user` message, then check in your code that Claude called it.
- **Keeping tool inputs valid against their schema:** use strict tool use.
- **Receiving the response itself in a fixed JSON shape:** use structured outputs.

Remove `{"type": "any"}` and `{"type": "tool", "name": "..."}` from those requests, since the Claude API returns a 400 `invalid_request_error` for both on these models.